With ordinary tools in the Claude API, on-demand loading is switched on by writing `defer_loading: true` into each definition. Tools that arrive from an MCP server over the MCP connector work differently, and a developer doesn't mark their definitions one at a time. Deferring everything a server offers, so that the tool search tool loads it only when needed, takes a single setting in the `default_config` of that server's `mcp_toolset` entry. Choosing per tool is done in the same entry's `configs`.